A woman who sells printed T-shirts online in many sizes and colors wants her promotion plan to reflect which exact versions sell fastest. She also runs a monthly shirt club that bills members on a recurring basis.

Anthropic's Small Business plugin has a content-strategy skill that turns sales data into a 30-day content brief. Beyond QuickBooks, PayPal and Square, it lists two additional data sources, with the mapping kept in the file `reference/v2_sources.md`.

Shopify supplies per-SKU velocity (how fast each individual stock item sells), variant performance, and product images that flow straight into asset generation downstream. Stripe supplies subscription and recurring revenue, where relevant.

For the shirt seller, Shopify data covers the sizes, colors and product photos, and Stripe data covers the club if she bills it there.